Editing a flagged agent's tool list in Claude Managed Agents leaves several things untouched. Sessions created before the edit still carry their original tool set, and coordinators or clients may be pinned to the earlier version of the agent. A risk detection fix is complete only when these are handled as well, which is the job of the step called **Update existing sessions**.